A bakery chain's developer has Claude update a weekly ingredient budget in a desktop spreadsheet program. Typing numbers works, but choosing the right cells is unreliable, and values end up in the wrong place.

Spreadsheet interaction is a known limitation of the computer use tool, the Claude Platform tool that operates a desktop through screenshots, mouse and keyboard. For selecting individual cells, the recommended approach uses two fine-grained mouse control actions, `left_mouse_down` and `left_mouse_up`, together with modifier-key combinations.

Because the application runs every call in its own environment, the developer should make sure that both actions are implemented, and can mention them in the prompt when the task involves cell selection. Even so, complex spreadsheet operations might still require multiple attempts, so the budget job should leave room for retries and the finished sheet should be reviewed.